**Q: I don't want my terminal tied up while QuickDesign renders a video. How do I start it now and collect the file after lunch?**

Start the job in the QuickDesign CLI without `--wait`, so that it returns immediately, and capture the id with `jq -r '.request_id'`. Later, run `video wait` with the provider and that id:

```bash
JOB=$(quickdesign video generate --provider seedance \
  --image https://cdn/foo.jpg --prompt "..." | jq -r '.request_id')
echo $JOB > /tmp/myjob.id

quickdesign video wait seedance "$JOB" --timeout 1800000 -o ./out.mp4
```

The second step can run from another terminal or a cron tick. `wait` re-polls the BFF, the QuickDesign backend that holds job state. It downloads the file when ready and prints the same JSON shape that `--wait` would have.